Email addresses of Cowork users reach the telemetry backend when an organization with a first-party deployment exports OpenTelemetry events. They appear among the event attributes under the name `user.email`. If storing them is unwanted, the backend is where to act, by setting up a filter or redaction rule for that attribute. This applies to first-party deployments only, since events from third-party Cowork deployments do not contain it.